The `url` of an enabled organization webhook endpoint (Claude API, beta) must differ from that of every other enabled organization webhook endpoint in the organization. The Admin API enforces this under `/v1/organizations/webhooks`: a request whose result would be two enabled endpoints with the same URL returns a `409`. The rule is stated for endpoints whose `state` is `enabled`.